Which fields does a rotation of an MCP OAuth credential in a Claude Managed Agents (beta) vault send? The PHP payload is shorter than the one used at creation: the `mcp_oauth` type, the new `access_token`, the new `expires_at` and a `refresh` array with the new `refresh_token`. The server URL, token endpoint and client settings are left out. Pass the credential ID positionally to `$client->beta->vaults->credentials->update`:

```php
$newAuth = [
    'type' => 'mcp_oauth',
    'access_token' => 'xoxp-new-...',
    'expires_at' => '2026-05-15T00:00:00Z',
    'refresh' => ['refresh_token' => 'xoxe-1-new-...'],
];
$client->beta->vaults->credentials->update($credential->id, vaultID: $vault->id, auth: $newAuth);
```